**Does the Team Chat OAuth example in the Zoom plugin cover acting as an individual user?**

Yes. The file `oauth-setup.md`, found under `partner-built/zoom-plugin/skills/team-chat/examples/` in the anthropics/knowledge-work-plugins GitHub repository, is titled "OAuth Setup (Team Chat API)" and is written for the Zoom Team Chat API, which it describes as performing user-level actions. That focus shows in the flow it lays out: a user is sent to Zoom's authorize URL, and the resulting tokens are stored per user. The example belongs to the partner-built Zoom plugin, a Claude plugin for planning, building and debugging Zoom integrations.